Pacing token use across a full agent loop calls for a different Claude API control than capping a single request. The per-request cap is `max_tokens`, a hard limit. For the task as a whole, a developer can tell Claude how many tokens the loop has, with the understanding that the number is a target and is not enforced as a ceiling. That number is the task budget.